**Worked example: clearing a retired team's repositories from a Claude Tag Bundle**

A team has finished its project, and an admin wants its Claude Tag Bundle to stop granting the listed GitHub repositories in Slack. A Bundle gives Claude repository access wherever it is attached. The admin works in Python with the Claude Tag API, which is in beta and limited to Claude Enterprise organizations, using an Enterprise Admin API key with the `write:claude_tag` scope in `ANTHROPIC_API_KEY`.

An update replaces each list that it sends and keeps the other, so clearing both the write access list and the read-only list means sending both empty:

```python
client = anthropic.Anthropic()

result = client.beta.organization.claude_tag.bundles.repositories.update(
    "capp_011CZkZjLP1cWxj5EtMmdgbq",
    repositories=[],
    read_only_repositories=[],
)
```

Three points shape how the admin reads the outcome.

1. **The call isn't possible for every Bundle.** Certain Bundles are beyond the API's reach for changes. For one of those, the admin opens claude.ai and edits the Bundle there, because that is the only place where it changes.

2. **Empty lists don't prove empty access.** With nothing in `repositories` or `read_only_repositories`, the Bundle can still hold access that neither list shows. Access to a personal account's repositories is one example. The admin's ticket should say "both lists cleared" and avoid "all GitHub access removed", because the lists fall short of a full audit. Access through another Bundle can also remain after a removal, which is worth checking before the request goes out.

3. **The change leaves a trace.** Altering a Bundle's repositories records an event in the Claude Tag Activity Feed, where the admin can look for the change later.